**How do I get token usage for just one workflow run in Managed Agents, not the whole session?**

Sum it from the threads. A workflow run in Claude Managed Agents (dynamic workflows, beta) executes an agent-written program whose agents work in session threads, and each of those threads carries the run's `workflow_run_id`.

1. List the session's threads.
2. Page through the list by sending each response's `next_page` as `page`, and stop when `next_page` is `null` or missing.
3. Keep the threads whose `workflow_run_id` matches your run.
4. Ignore any thread that has no `usage`, and add the token counts in `usage` for the rest.

Finished runs can be measured this way too, since archived threads, which show status `terminated`, remain in the list.